The `bash` tool decides whether the model gets a list of sandbox skills in Claude Managed Agents on Amazon Bedrock. Sandbox skills are the skills in a folder supplied for the session's sandbox, and the model gets a list of them only if the session's agent has `bash` enabled. Only the `bash` settings on the session's agent count. Those settings apply to every agent in that agent's `multiagent` roster.